A consultant who sets up tools for a chain of three coffee shops wants to know where the details behind the reorder math live. The inventory-planner skill in Anthropic's small-business plugin (GitHub repository anthropics/knowledge-work-plugins) has five reference files:

- `reference/data_sources.md` covers Shopify, Square, NetSuite and the CSV path, with required fields.
- `reference/velocity_and_reorder.md` covers the 7/28-day math, distortion handling and reorder sizing.
- `reference/seasonality.md` covers when to adjust, when to ask, and how to say which was done.
- `reference/po_drafting.md` covers purchase order structure and vendor email drafting.
- `reference/gotchas.md` covers the mistakes that stock out a bestseller or bury cash in a pallet.

For the math question, the consultant would open `reference/velocity_and_reorder.md`, where 7/28-day refers to sales rates measured over the last week and over four weeks.